# Questions about handling a compaction response in the Claude Messages API

Threshold compaction is a beta feature enabled by the `compact_20260112` edit. At a token trigger, the API returns a `compaction` block meant to hold a summary. Message threads, which are stored append-only conversations, support it on the Claude API, Claude Platform on AWS, and Claude in Microsoft Foundry.

**Does a thread always report `stop_reason: "compaction"` at the trigger?**
No. If safeguards blocked the summary, the value is `"refusal"`. Either value can accompany a block with `null` content, because the API stops at the trigger even without a summary. Test for the block. The request that reached the trigger isn't stored.

**Will a retry produce the missing summary?**
It might. Resending makes another summary call, and that can fail too, as can happen when the request has `tools`. Following a refusal, a second refusal is possible, so writing your own summary or sending the full conversation without `thread` is the better route.

**Is writing my own summary always safe?**
Not while an async tool call is running, meaning its latest `tool_result` has `status: "running"`. A thread begun from your text doesn't include that call, so later results have no call to answer. Resending or dropping `thread` preserves the call, and dropping `thread` is the one to use after `"refusal"`.

**Can I shrink my message list to the block plus the last three messages?**
Only after two checks. See whether an async call was running at the block, and whether any of the three messages contains a `tool_result` for a call from before them. If either holds, keep the list intact, append the response, and continue the request. Here too, locate the block instead of relying on `stop_reason`.